**Q: Our Claude Agent SDK app resumes sessions fine on my laptop. Why would I bother with an external session store?**

On one machine you may not need it, since transcripts already land in local JSONL files. A `SessionStore`, the adapter that mirrors Agent SDK transcripts to your own backend, is commonly adopted for three reasons. The first is multi-host deployment: serverless functions, autoscaled workers, and CI runners have no common filesystem, and a shared store lets replicas resume each other's sessions. The second is durability, because local containers are ephemeral while an external store outlasts restarts and redeploys. The third is compliance and audit: transcripts are kept in storage you already govern, under your own retention rules, encryption, and access controls.